An organization that wants to see whether its teams are adopting Claude Code, and what productivity results from that adoption, can monitor both in one place. Owners of a Team or Enterprise plan have this view, and so do users of the Claude Console. The feature that provides it is called Claude Code usage analytics, and it follows productivity metrics and adoption patterns from team to team.